A Claude API key that is not scoped to a single workspace is used together with a workspace ID supplied by the client. With the Anthropic Python SDK, the ID travels as a default header configured when the client is built. The developer passes `default_headers` to `anthropic.Anthropic` and puts the ID, written below as the placeholder `wrkspc_...`, under the key `anthropic-workspace-id`.

```python
import anthropic

# For a key not scoped to one workspace
client = anthropic.Anthropic(
    default_headers={"anthropic-workspace-id": "wrkspc_..."}
)
```